Can the lifetime of a file in the Claude Files API be extended or reduced after upload? It can't: the expiry is chosen at upload time and stays as set. For that reason, C# developers need to decide the value before calling `client.Files.Upload`, where it goes in the `ExpiresInSeconds` property of `FileUploadParams`. Calling `client.Files` with no beta header requires Anthropic C# SDK 12.41.0 or later.